**Letting your team open Transcripts and Safety Cases**

Giving colleagues read access to Transcripts and Safety Cases in your own Amazon S3 bucket takes no edits to the resources made by the setup file. The work happens in your users' IAM policies. Keep S3 access to five prefixes and no others: `transcripts/`, `review-cases/`, `review-responses/`, `review-summaries/`, and `review-notices/`. For customer-owned storage in the Enterprise Frontier Safeguards (EFS) beta, fetching files there needs `s3:GetObject`, decrypting needs `kms:Decrypt` on the key, and listing needs `s3:ListBucket` on the bucket, restricted by an `s3:prefix` condition.